**Code review: three PostgreSQL connection strings ahead of a self-hosted Claude Managed Agents upgrade**

The rules applied here hold whichever release you upgrade from, and the new server won't start while any connection string in the database settings breaks them.

**String 1**

```text
postgres://app:secret@db-a:5432/agents?host=db-b&ssl=true
```

*Reviewer:* The query, which is everything after `?`, names `db-b` while the rest of the URL names `db-a`. A query may not disagree with the URL on user, password, host, port or database. Keep the query's value, `db-b`, and delete `db-a`. Replace `ssl` with the `sslmode` parameter too.

**String 2**

```text
user=app password=it's\ok host=db-a dbname=agents
```

*Reviewer:* Another key follows `password`, so the value goes in single quotes, with a backslash before each quote or backslash inside it. The same rule covers `sslpassword`.

```text
user=app password='it\'s\\ok' host=db-a dbname=agents
```

A password has three permitted homes: after the username in a URL, the `password` key, or `PGPASSWORD`. The text `password=` must never be embedded in some other value.

**String 3**

```text
user=team:app port=5432,5433 dbname=agents channel_binding=require
```

*Reviewer:* Several changes are needed.

- The username contains `:`, which isn't allowed.
- No host appears. Name one in the string, in its PostgreSQL service file, or in `PGHOST`.
- Two ports work only with two hosts. Give a single port, or exactly one port for each host.
- The author says that this login uses a token. Delete `channel_binding=require`, which has to go for tokens and every other method besides a SCRAM password.